# Decision guide: which icon formats should an MCP client accept?

A team building a Model Context Protocol (MCP) client under specification 2026-07-28 must decide which icon types to render. The starting rule is that icon metadata and icon bytes are untrusted: consumers MUST take precautions against network, privacy and parsing risks. Part of that duty is maintaining a strict allowlist of image types.

**PNG and JPEG: always on the list.** A client that renders icons MUST support `image/png` and `image/jpeg` (plus `image/jpg`).

**WebP: recommended.** Clients SHOULD support `image/webp`.

**SVG: recommended, with precautions.** SVG scales, and a server can signal this with `"sizes": ["any"]` in the optional `sizes` array, where fixed-size images use values like `["48x48"]` or `["48x48", "96x96"]`. Clients SHOULD support `image/svg+xml`, but an icon MAY carry executable content, and SVG can embed JavaScript or use extended capabilities. Two responses are allowed: a client MAY sanitize icon files before rendering, or it MAY disallow the file type. A client with a sanitizer can accept SVG, and a client without one can decline it.

**Any format with frames or large dimensions.** Excessive frames, as in GIFs, are one route to resource exhaustion, along with oversized images and large dimensions. The client has to be resilient to these attacks and MAY enforce limits on image and content size.

**How to apply the list.** Check the file, not the label. An entry such as the one below proves nothing about the bytes behind it:

```json
{ "src": "https://example.com/icon.png", "mimeType": "image/png", "sizes": ["48x48"] }
```

MIME type information is advisory. Validate MIME types and contents before rendering, detect the content type via magic bytes, and reject the icon if the types disagree or the type is unknown.